**Q: I'm still undecided on branding, so I figured I'd ship my Claude plugin as `My_Helper` and rename it in version 2. Any problem with that?**

There are three. The `name` field in the plugin's manifest, `.claude-plugin/plugin.json`, is what people use to install the plugin and refer to it, so it should never change after release. Settle on it before you ship.

The format is also off. Use lowercase words joined by hyphens, as in `expense-reports`. Finally, make the name specific to your product, which a generic label like "helper" isn't.

```json
{
  "name": "expense-reports",
  "displayName": "Expense Reports"
}
```

That excerpt shows the hyphenated `name` beside the separate `displayName` field. Anthropic's directory also runs its own checks on the name.